**One workbook for all the numbers in an initiation report**

Six tabs have to be confirmed with Claude's XLSX skill during report assembly, which is Task 5 of the initiating-coverage skill in Anthropic's anthropics/financial-services repository. They are Revenue Model, Income Statement, Scenarios, DCF (discounted cash flow), Sensitivity Analysis and Comparable Companies. All of them live in one workbook, because Task 3 adds its valuation tabs alongside the modeling tabs built in Task 2. According to the workflow, every piece of quantitative data needed for assembly is therefore in the Task 2 financial model, `[Company]_Financial_Model_[Date].xlsx`.